**Code review: an effort setting in a Python call to Claude Opus 5.6**

The pull request contained this Claude Messages API call:

```python
client = anthropic.Anthropic()

response = client.messages.create(
    model="claude-opus-5-6",
    max_tokens=4096,
    messages=[{"role": "user", "content": "Summarize this changelog in one line: fixed login bug, faster search."}],
    output_config={"effort": "adaptive"},
)
```

**Comment 1, blocking.** `adaptive` does not belong in `output_config.effort`. Effort sets how much work Claude puts into the whole response, and its values are levels. `adaptive` is a mode of thinking, which is the reasoning Claude can do before it answers.

**Comment 2.** The author proposed deleting `output_config` as a fix. That would run, because effort is always on in the Messages API and a request with no value gets the model's default level. An explicit value is still better practice. Defaults are not the same across models, and the right starting level depends on both the model and the workload.

**Comment 3.** A one-line summary is a simple task. `low` is meant for simple or speed-sensitive work and can cut response time and cost significantly. Higher levels are for cases like agentic coding and complex reasoning.

Suggested revision:

```python
response = client.messages.create(
    model="claude-opus-5-6",
    max_tokens=4096,
    messages=[{"role": "user", "content": "Summarize this changelog in one line: fixed login bug, faster search."}],
    output_config={"effort": "low"},
)
```

**Comment 4.** Please run this on real changelogs before release. The effect of an effort level depends on the type of task, so performance should be evaluated on the actual use case prior to deployment.